A new organization is the right home for the Enterprise Frontier Safeguards (EFS) beta for one kind of company on Claude Platform on AWS. That company leaves its current organization unconfirmed: it doesn't state in the Verification Portal, or through its account team, that the organization is free of protected health information (PHI). The case applies when the company has both a Business Associate Agreement (BAA) with Anthropic and Legacy Zero Data Retention (ZDR).